Advisor is a deprecated Claude Code feature that turns off starting in January 2027. It works with a Claude subscription and with the Anthropic Console. On Claude Platform on AWS and Google Cloud (Anthropic managed), it works with Claude Code v2.1.300 or later. Advisor is unavailable on Amazon Bedrock, Google Cloud (Google managed), and Microsoft Foundry.